**`low` effort: strength and caveat**

`low` effort makes Claude Fable 5.1 often competitive with Claude Opus and Claude Sonnet models on cost per task while scoring higher. Include it in the comparison wherever you would otherwise run a smaller model at a higher effort level. The caveat concerns tools: at `low`, Claude Fable 5.1 calls search and retrieval tools less often and may answer from memory instead.